# Reference card: where browser use tokens come from

A Messages API request that declares Claude's browser use tool (`browser_toolset_20260801`) is priced under standard tool use pricing. The toolset bundles individual member tools, such as `navigate`, `read_page` and `left_click`. The table lists each thing that changes the token total.

| Item | Effect on tokens |
| --- | --- |
| Toolset with default members, Claude Sonnet 5 | About 6,670 input tokens |
| Toolset with default members, other supported models | About 6,610 input tokens |
| All four optional members turned on | About 880 more |
| Members turned off through `configs` | A lower count |
| Screenshots and zoom images in tool results | Billed as image input |
| Text tool results | Extra tokens for accessibility trees, page text, and console or network entries |
| Computer use, bash, text editor or custom tools in the same request | Each has its own token cost |

The first two rows, roughly 6,600 tokens in either case, pay for two things: the definitions of the member tools and the tool use system prompt. With every optional member enabled, the overhead comes to about 7,550 tokens on Claude Sonnet 5 and about 7,490 on the others.

The rows for images and text depend on what your application sends back to Claude after running each call. The last row is a reminder that the browser figure covers the browser toolset only. An agent that reads a page and then edits a file with the text editor tool pays for both tools.

Every number above is approximate. Two measurements apply to a specific request: before sending it, the token counting endpoint gives an estimate, and after sending it, the `usage` field of the response reports the exact count.